An engineer at an online music school wants his app to receive the camera feed of the teacher alone during a group lesson held on Zoom. With Zoom RTMS, the Zoom service that streams meeting media to an app, this takes five steps, as laid out in the RTMS troubleshooting guide of the partner-built Zoom plugin in Anthropic's knowledge-work-plugins repository:

1. Open the video media socket with `VIDEO_SINGLE_INDIVIDUAL_STREAM`.
2. Handle `PARTICIPANT_VIDEO_ON` / `PARTICIPANT_VIDEO_OFF`, which say whose camera is available.
3. Choose one `user_id`, here the teacher's.
4. Send `VIDEO_SUBSCRIPTION_REQ`.
5. Wait for `VIDEO_SUBSCRIPTION_RESP`.

The explicit request is needed because the camera events never switch the socket themselves. Two limits shape his design. Only one participant stream is supported at a time, and a newer subscription overrides the previous one, so subscribing to a student would replace the teacher's stream.